**Welcome note for a new teammate: after we press submit**

You'll be looking after our bulk summarization jobs, which run on the Claude API's Message Batches API. A Message Batch is a list of Messages requests that the platform processes asynchronously, so the create call returns without any summaries in it. Here is how to follow a job from there.

Everything starts from the batch's `id`, a string that looks like `msgbatch_01HkcTjaV5uDC8jWR4ZsDV8d`. The creation response contains it. If you ever inherit a job without one, call the list endpoint, which covers every Message Batch in the Workspace, and pick it out there.

You can check progress in either of two places. The Console shows batches at https://platform.claude.com/workspaces/default/messages/batches, and the retrieval endpoint, `messages/batches/retrieve`, returns the batch object to your code. Read two things on that object. The `processing_status` field is `in_progress` for a new batch and changes to `ended` when every request has finished processing. The `request_counts` object tallies how many requests are still processing and how many landed in each result type.

Wait for `ended` before you go looking for output, because that status is what tells you the results are ready. At that point the batch's `results_url` property is where the results can be downloaded. The Console offers the download too, but only if our organization's permissions allow it, so don't build a routine that depends on that route until you have confirmed access.

One habit to pick up early: stream the results instead of downloading them all at once. A batch can hold up to 100,000 requests, and the output can be large.